**`bootstrap`, the admin CLI command for new environments**

`bootstrap` is the `cma-server-admin` command that creates an environment and its environment key for workers you run against a self-hosted Claude Managed Agents server. The binary is at the top of the release archive, so change to that directory first. The Claude Console isn't used for this.

```bash
echo "$ANTHROPIC_API_KEY" | ./cma-server-admin bootstrap \
  -base-url http://127.0.0.1:8400 -name my-env -key-file -
```

Here `ANTHROPIC_API_KEY` holds the server API key, and the address suits workers on the quickstart stack's machine.